Knowing that a canceled batch has finished shutting down takes the same check as knowing that an ordinary batch has completed. In Claude's Message Batches API, both kinds finish with `processing_status` set to `ended`. Right after the cancel request the field reads `canceling`, so the Python code below keeps calling `client.messages.batches.retrieve` until the value changes to `ended`.

```python
import time
import anthropic

client = anthropic.Anthropic()
batch_id = "msgbatch_01HkcTjaV5uDC8jWR4ZsDV8d"

client.messages.batches.cancel(batch_id)
while client.messages.batches.retrieve(batch_id).processing_status != "ended":
    time.sleep(60)
```